**Q: Python example for registering a customer's S3 bucket with EFS?**

In the Anthropic Python SDK, call `client.beta.organization.external_storage.create`. This is the Admin API registration for Enterprise Frontier Safeguards (EFS, in beta on Claude Platform):

```python
import anthropic

client = anthropic.Anthropic()

storage = client.beta.organization.external_storage.create(
    display_name="Example Co retention",
    user_profile_id="uprof_011CZkZCu8hGbp5mYRQgUmz9",
    provider_config={
        "type": "aws",
        "account_id": "444455556666",
        "bucket_name": "exampleco-claude-retention",
        "region": "us-east-1",
    },
)

print(f"id: {storage.id}")
print(f"status: {storage.status.type}")
```

Replace the user profile ID, AWS account ID, bucket name and region with your customer's values. The returned object gives you `storage.id` and `storage.status.type`. Authenticate with the credential for customer-owned storage requests, which differs from the one for onboarding calls.